The acceptance prompt for a plugin entry's `headersHelper`, the command that prints HTTP headers for an archive download, binds Claude Code to what it displayed. In the plugin's `/plugin` view, the shell's `claude plugin install` and `claude plugin update`, and the VS Code extension, Claude Code runs only the shown command for the shown archive URL. If either changed in between, it refuses the install or update. A difference limited to the query string is not counted as a change, except in the VS Code extension or with `--accept-command`.